# Postmortem: the reply parser that broke after a header change

**Summary.** A Python service uses the MCP connector (beta), which lets Claude Messages API requests reach a remote MCP server directly. The team switched its beta header from `mcp-client-2025-11-20` to `mcp-client-2026-09-15`, and the reply parser began failing.

**Why the header changed.** The team wanted pinned tool lists, which hold a server's tools steady for a conversation. The `mcp-client-2025-11-20` version offers no pinning, and no images from MCP tools either. Pinning needs `mcp-client-2026-09-15` or `mcp-client-2026-11-21`.

**Cause.** The parser assumed that the first block was the one it wanted:

```python
block = response.content[0]
```

Under either of the two newer headers, a response opens with an `mcp_tool_listing` block whenever the API asks a server for its tools while producing it. The block is a record of what the server returned: `mcp_server_name`, plus a `tools` array of names, descriptions and input schemas. There is one such block for every server asked, so skipping a fixed number of blocks would not be a dependable repair.

**Fix.** The parser now selects blocks by `type` and never by position:

```python
calls = [b for b in response.content if b.type == "mcp_tool_use"]
results = {
    b.tool_use_id: b for b in response.content if b.type == "mcp_tool_result"
}
for call in calls:
    print(call.name, results.get(call.id))
```

The lookup works because a tool call shows up in the response as two blocks. The `mcp_tool_use` block describes the call, the `mcp_tool_result` block carries the output, and the result's `tool_use_id` equals the call's `id`, for example `mcptoolu_014Q35RayjACSWkSj4X2yov1`.